**Does every self-hosted Agent Proxy for Claude Code need a Google Cloud identity? And could I just use my own Google login for it?**

It's needed in two cases only: when the proxy's secrets file reads values from Google Cloud Secret Manager, or when the file has entries that add Google Cloud tokens to sessions' requests. If neither applies to your self-hosted Agent Proxy, there's nothing to set up.

When you do need one, use a service account and not your own or anyone else's sign-in. The proxy locates that account the same way Google Cloud's Application Default Credentials do, for example from the metadata server on a Google Cloud VM or from a file named by `GOOGLE_APPLICATION_CREDENTIALS`.